**Q: I left out the options when creating my TypeScript MCP client because I assumed automatic protocol version negotiation was the default. Is it?**

It isn't. In the TypeScript SDK for the Model Context Protocol (MCP), version 2.0.0 or higher, the default negotiation mode is `'legacy'`. To get automatic negotiation you have to set `"auto"` explicitly in the second argument of the `Client` constructor:

```typescript
import { Client } from "@modelcontextprotocol/client";

const mcp = new Client(
  { name: "mcp-client-typescript", version: "1.0.0" },
  { versionNegotiation: { mode: "auto" } },
);
```

With `versionNegotiation: { mode: "auto" }`, the `Client` probes `server/discover`, and it falls back to the `2025-11-25` handshake. The protocol version is agreed with the server when you call `connect`. The 2026-07-28 edition of the "Build an MCP client" tutorial sets this option in its constructor.